Ben, a solo developer, wants a second try at a bug whose first automated fix went nowhere, but the tool refuses to start another run for it.

In the Sentry autofix quickstart from anthropics/claude-quickstarts, "already has a session" or "has ended" means the process is already driving a session with that `sentry_short_id` (the metadata key used to avoid duplicate fixes), or that session is terminated. Ben can wait for it, or archive the session to run the issue again, either in the Console or with:

```bash
ant beta:sessions archive --session-id ... < /dev/null
```

A log line saying "(picked back up)" needs no action. It is the recovery path: a session existed with no driver because the host restarted or lost its stream, so `drive()` replayed the event log and carried on.